**Q: If I put a Claude Code deep link on our monitoring dashboard, the session runs on the dashboard's server, right?**

It doesn't. A deep link, meaning a `claude-cli://` URL that launches Claude Code, can be hosted anywhere, but the session always opens locally on the computer where the link was clicked. The dashboard only displays the URL. When an engineer clicks it, their own operating system receives the link and starts Claude Code in a new terminal window on their own machine.

Each person who clicks therefore needs the `claude-cli://` handler registered on their computer, which Claude Code does after they send a prompt in an interactive session there. The dashboard, for its part, has to allow custom URL schemes.